**Q: How do the usage caps differ across Claude Free, Pro, Max and Ultra?**

Claude's individual plans have two usage limits, one that applies every 5 hours and one that applies every week.

For the 5-hour limit, Free is listed as "Limited", Pro is 1x and Max is 5x. Ultra has no 5-hour limit, a condition that holds for verified accounts.

For the weekly limit, Free is again "Limited", Pro is 1x, Max is 5x and Ultra is 10x. Ultra therefore still has a weekly cap.

According to Anthropic's pricing page, how fast you reach a limit depends on the model you use, how long your chats are, and how large your files are.